An architecture firm adds several people a month, and its operations developer is tired of inviting each one to the Claude Console organization by hand. She plans an onboarding script that does it, and she would also like the script to have Claude write a welcome note.

The inviting half calls for an Admin API key. This kind of Claude Platform key works with the APIs that manage and report on an organization, such as the Admin API and the Compliance API. Inviting members and reading usage are examples of managing an organization.

The welcome note is a different matter, because an Admin API key can't call Claude. For that step the script needs a credential that can. One option is a Developer API key, the kind that works with Messages, Files, and Managed Agents.